A label such as `prod-us-key` lets people recognize a CMEK external key config in the Claude API without reading its ID. The label must be between 1 and 255 characters long when given as a string, so an empty string is too short, and null is also accepted. It is set through the optional `display_name` parameter in the body of `POST /v1/organizations/external_keys/{external_key_id}`, the beta Update External Key endpoint.